**Checklist for plugin and mod authors: Claude Code 2.1.327**

Plugins and mods extend Claude Code, and either can use hooks: a plugin can have a permission hook, and a mod can hook tool calls. Release 2.1.327 changed how Claude Code treats these extensions. Check each item against what yours does.

- **Permission hooks under evaluation.** When a plugin is evaluated with the command below, the command's own deny rules are kept over the plugin's permission hook. Calls that the hook let through are flagged.

  ```bash
  claude plugin eval
  ```

- **MCP server logs.** For elicitation requests and hook answers, the logs record the mode, the action and the field names. The full contents are no longer recorded.

- **Artifacts in organizations that approve each new one.** Where that approval is required, an artifact can be refused if only a plugin created or allowed it. A session that has nobody to ask does not show a permission prompt; it refuses the new artifact at once.

- **Mods and Code Mode.** Code Mode used to refuse to start when an installed mod hooked tool calls. It no longer refuses for that reason, although an administrator can still keep it off through managed settings.

- **Load order.** Restarted background subagents now wait for plugins to load, and so do turns that start by themselves. A related wait applies to model settings: the first subagent on a model holds for up to 1.5 seconds (10 in `claude -p`) to get that model's settings from Anthropic, where it previously started without them.